# Worked example: reading pull request data after adopting Claude Code

Suppose an engineering manager wants to know whether her team's output has changed direction since it began using Claude Code. She decides to use contribution metrics, the feature that Anthropic introduced in public beta on January 29, 2026.

**Step 1: collecting data.** Her organization installs the Claude GitHub App, switches on the GitHub Analytics toggle found under Admin settings > Claude Code, and authenticates to its GitHub organization. From then on, the metrics begin to fill in automatically as the engineers work with Claude Code.

**Step 2: choosing a measure.** She starts with merged pull requests (PRs). Anthropic used a PR measure for its own engineers: in the January 29, 2026 announcement it reported that PRs merged per engineer per day had increased 67% as Claude Code adoption grew internally. That number describes Anthropic's experience, and her team's result has to come from her team's data.

**Step 3: noting the limit.** Anthropic's stated view is that PRs, taken alone, measure developer velocity incompletely. It also said that it has found them a close proxy for what engineering teams care about, namely shipping features, fixing bugs and delighting users faster.

**Step 4: adding other measures.** She places the PR data next to the sprint velocity and DORA metrics that her team already records. This follows Anthropic's recommendation, since contribution metrics were designed as a complement to existing engineering KPIs (key performance indicators) and are meant to help a team understand directional changes from adopting Claude Code.